**Disconnecting a Slack workspace: are Claude Tag transcripts safe?**

*If we disconnect a Slack workspace, can we still pull its Claude Tag sessions through the Compliance API afterward?*

No. Disconnecting the workspace deletes its Claude Tag session transcripts, and the Compliance API cannot return them after that. Two other actions have the same effect: removing a channel, and deleting the channel in Slack.

Claude Tag sessions run in the cloud, and their transcripts have no default retention period. Your organization controls their lifetime, because they are deleted with their channel or Slack workspace. If you must retain them, export them to your own archive as you ingest them, so the copy exists before any of those three actions occurs.